**Q: I assumed the SEP-1330 validation work only looked at the new multi-select enums. Is that right?**

No, it was broader than that. The validations in SEP-1330, the Model Context Protocol (MCP) elicitation enum proposal created on 2025-08-11, covered five varieties:

- legacy single selection with titles (the form that uses `enumNames`)
- single selection without titles
- single selection with titles
- multiple selection without titles
- multiple selection with titles

"Titled" means that each value has a separate display name, while "untitled" means that the values stand on their own. Every one of the five example schemas was tried with a correct selection and with an incorrect selection. These checks belong to the design as accepted, and the current MCP specification governs anything changed since.